**Latest Version Listing Only, a rejected option in SEP-1730**

Latest Version Listing Only was an alternative in SEP-1730, the Model Context Protocol (MCP) SDK tiering proposal created 2025-10-29. It would have simply listed "supports MCP date" for each SDK. The proposal rejected it because version support may be incomplete, as when an SDK supports a dated version except for OAuth, and because version numbers alone don't indicate production readiness. Such a listing also gives no indication of maintenance commitment or issue response times, lacks security patch timelines, and doesn't communicate dependency update policies.